**Am I right that the Cloudinary connector for Claude can pull media out as well as push it in? I think I saw something about archives.**

You are right. The Cloudinary connector's listing in the Claude marketplace names three download and archive tools: `download-asset`, `download-asset-backup` and `generate-archive`. The archive tool you remember is `generate-archive`. Backups have their own tool, `download-asset-backup`, listed separately from the ordinary `download-asset`. In the other direction, the connector includes `upload-asset`. The listing gives these tools by name and does not spell out their parameters.